After some trial and error, a regional sales lead has found a good way to produce the monthly review with an AI assistant's help. The trouble is that her five account managers each go about it differently, and the results are hard to compare. She wants her method to become the team's method.

In Claude for Google Workspace, the beta add-on that brings Claude into Google's apps, she can save it as a skill. A skill here is a saved workflow: when a process works, the user saves it, and the team then runs it the same way. Skills run across Docs, Sheets and Slides, so consistency is available whether the account managers are working in a written report, a spreadsheet or a deck. Her step is to save the working process as a skill for the team to run.